**Architecture memo: a nightly tagging job on Claude in Amazon Bedrock**

*Goal.* Tag 60,000 archived articles each night, at about 5,000 input tokens each, using Claude in Amazon Bedrock on the `bedrock-mantle` endpoint.

*Request style.* The Message Batches endpoint is not available on `bedrock-mantle`, so the job sends Messages API requests. Articles cannot be referenced through the Files API or through URL sources, since both are unsupported there for documents and images. The job also cannot call the Models, Admin, Compliance, or Usage and Cost endpoints.

*Duration.* One run totals 300 million input tokens. At the default quota of 2 million input tokens per minute (TPM), it takes at least 150 minutes. Raising the quota to 5 million input TPM lowers that floor to 60 minutes. That level, together with up to 500,000 output TPM, can be requested without additional Anthropic approval.

*A second ceiling.* Sixty thousand requests in 60 minutes is 1,000 requests per minute (RPM). AWS enforces RPM limits on the Bedrock side, so any adjustment goes through AWS Support.

*Observability.* The service emits logs to CloudWatch and to CloudTrail. We will keep activity logs for a rolling 30 days or longer, as Anthropic recommends for understanding usage and investigating issues. Data handling falls under Amazon Bedrock, as set out in AWS's "Data protection in Amazon Bedrock".

*Failures.* The job records the `request-id` of each failed response. Support requests go to AWS Support or our AWS account team and include those IDs and the AWS account ID.